**The Managed Agents session stream: drops and reconnection**

The session stream carries a Claude Managed Agents session's events to the client, and it is not guaranteed to last a whole turn. It can drop. The server can also end it with no error after several minutes without an event, for example during one long tool call. A client of a session with async tools reconnects until the turn is over, and reads the event history to pick up whatever it missed.